**Q: I assumed you always have to run `/compact` by hand in Claude Code or you'll hit "Prompt is too long". Is that right?**

No. Claude Code has auto-compact, which summarizes older parts of the conversation automatically. It is enabled by default and normally keeps the `Prompt is too long` error, raised when the conversation plus attached files exceeds the model's context window, from appearing.

If you keep seeing the error, check whether you disabled auto-compact, either in `/config` or with `DISABLE_AUTO_COMPACT`, and switch it back on. Leaving it off is allowed, but then manual compaction is your job: run `/compact` yourself before the context window fills up.